**Onboarding conversation: what the server sees of an upload**

A new engineer joined a team that runs the AI security server for Inference hooks in a Claude Enterprise organization, with the beta file checks turned on through **Check files**.

**New engineer:** I attached one document in a project, and we got two file frames. Did I break something?

**Mentor:** No. A document attached in a chat or a project can produce two frames. Each has its own `request_id` and needs its own verdict, and nothing links them.

**New engineer:** Could I remember the first answer by file name and reuse it?

**Mentor:** Names won't support that. When an upload replaces a stored file, `file_name` is the stored file's name and everything else in `file` describes the new file. The frame never tells you which case you're in. Decide from what the frame holds, and the same file gets the same answer however often it comes. Uploading it again tomorrow is another new frame.

**New engineer:** So we see each upload at least once.

**Mentor:** Some we never see. Anthropic can refuse a file without sending a frame, such as one over our size limit. It can also let a file proceed with no frame, such as one that no file check covers.

**New engineer:** What if **Send file content** is on and Anthropic can't read the file? Do we get an empty frame?

**Mentor:** We get nothing. If Anthropic has to send content and can't read the file, there's no frame, and our **Failure handling** setting decides that file.

**New engineer:** Then my script that reports frames as "files uploaded" can be wrong in both directions.

**Mentor:** Yes. Rename the column to "file frames received".